A plan line reading "(known after apply)" can be the only sign that a custom tool's permission policy, set outside Terraform, is about to be lost. The loss happens on editing or moving a custom tool whose `permission_policy` the configuration omits, a value that the service supplies itself. The behavior belongs to `anthropic_beta_bedrock_agent` in the Anthropic Terraform provider.